**Suppose our install fails just one of the no-gap preconditions. What does the fallback cost us? It's a Claude Enterprise MCP tunnel on Docker Compose.**

One unmet precondition out of the four rules out the no-gap method, which runs a second Compose project beside the first. You use the ordinary deploy instead, and it has a gap: the host accepts no new requests until the open calls finish and the new tunnel client has connected. A stopping tunnel client allows open calls up to 60 seconds to end.

Edit the files in `config/`, then recreate the proxy and tunnel client containers together from the install's deployment directory. Restarting only the proxy can cut open calls.

```bash
docker compose stop tunnel-client &&
  docker compose up -d --force-recreate mcp-proxy tunnel-client &&
  sleep 5 && docker compose logs mcp-proxy
```